**Should you apply to the Claude for Open Source Program? A decision guide**

Anthropic's Claude for Open Source Program gives open-source contributors 6 months of free Claude Max 20x by application. It lists five groups who should apply: maintainers and library authors, core contributors, active contributors, community builders, and maintainers of critical infrastructure. The questions below help place you among them.

1. *Are you a listed committer or maintainer on a recognized foundation or language project?* If so, you are a core contributor. Examples include CPython, the Rust team, the Node.js TSC, an Apache PMC, CNCF, Kubernetes, the Linux kernel, Django and Rails, along with similar projects.

2. *Do you mostly contribute to other people's repositories?* Count the pull requests you authored that were merged into repos you don't own during the last 12 months. At 100 or more, you belong to the active contributor group.

3. *Does a repo you maintain have a high OpenSSF criticality score?* A score of 0.4 or above on any repo you maintain puts you in the critical infrastructure group.

4. *Do others build on your packages, or send code to your repo?* Then look at the criteria for maintainers and library authors, or for community builders.

5. *Does none of the five describe you exactly?* If you maintain something the ecosystem quietly depends on, Anthropic's advice is to apply regardless and explain what the project is.